**Q: We have three sandbox values files, and our nodes come with the images preloaded. Can I set the pull policy in just one of them? Self-hosted Claude Managed Agents, upgrading from 0.16.0.**

Set it in all three. On Kubernetes clusters with images preloaded on nodes, an upgrade from 0.16.0 or earlier needs `image.pullPolicy` set to `IfNotPresent` in every sandbox values file, such as `cma-values.yaml`. Without that setting, sandboxes don't start.

```yaml
image:
  pullPolicy: IfNotPresent
```

Preparing the upgrade includes copying each sandbox values file to the new archive's top directory, so that's a convenient moment to confirm that every copy carries this setting.